**One symptom, two remedies: long replies in self-hosted Claude Managed Agents**

Short answers arrive and lengthy ones fail. On a self-hosted Claude Managed Agents server that reaches the model through a model gateway, this pattern has two different fixes, and the right one depends on whether the server streams replies, meaning that it receives them piece by piece while they are generated.

Finding out is a matter of reading the configuration. Exactly one arrangement doesn't stream: the `gateway` provider with `inference.gateway.streaming` turned off. An operator can be in that arrangement without having chosen it, because the setting is off by default for the `bedrock-invoke` and `vertex-raw-predict` formats. All other configurations stream.

When the server streams, suspect buffering, where the gateway holds the reply back instead of passing it along. The relevant limit is `limits.stream_idle_timeout`, five minutes unless changed. A reply held beyond that point makes the server try again, and it keeps retrying until the turn fails. Every one of those attempts might be billed, so the failure can cost money as well as time. Switch buffering off at the gateway. Only when the gateway gives you no way to do so should you disable streaming on the server.

When the server doesn't stream, look at read timeouts. Raise them on the gateway and on its proxies until they equal `limits.model_call_timeout`, which is 20 minutes by default.

As an example, take a `gateway` provider with the `vertex-raw-predict` format and no explicit `streaming` value. That server isn't streaming, so its long-reply failures call for the read timeout fix.